**Reading or replacing an organization's IP allowlist from code**

A script that needs to fetch an organization's current IP allowlist, or swap in a new one, can do so whether the organization is on the Claude Console or on Claude Enterprise (claude.ai). The interface for both read and replace is the Admin API. This support has been available since December 9, 2026, and it is in beta, so requests involve a beta header.